Some toasts produced by a wedding-speech helper come out stiff, and the developer wants to study them next to the timing data. The current habit is to paste text into a scratch file and match it to OpenTelemetry traces by timestamp, which is slow and easy to get wrong.

The Anthropic PHP SDK can record content in its traces. The setting is `contentMode`, its value is `'content'`, and it sits in a nested `traces` array within the client's `openTelemetry` option:

```php
$client = new Client(
    openTelemetry: [
        'tracerProvider' => $tracerProvider,
        'traces' => ['contentMode' => 'content'],
    ],
);
```

The nesting matters: `contentMode` goes inside `traces`, and `traces` goes inside `openTelemetry`. The `tracerProvider` key in this example is a separate setting that selects which OpenTelemetry provider the client uses. Calls made through this client are then traced with content recorded.